**Authenticating a request for an RBAC Group**

To authenticate when retrieving an RBAC Group from the Claude API, the documented curl example passes the API key as a bearer token. The key is kept in the shell variable `ANTHROPIC_API_KEY` and sent in the last header of this command:

```bash
curl https://api.anthropic.com/v1/organizations/rbac_groups/$RBAC_GROUP_ID \
    -H 'anthropic-version: 2026-10-21' \
    -H "Authorization: Bearer $ANTHROPIC_API_KEY"
```

That header is `Authorization`, and the endpoint being called is Get RBAC Group. Access to the RBAC Groups API is limited to Claude Enterprise organizations.